An advisor in Claude Managed Agents (beta) is a model that gives an agent strategic guidance mid-turn, and it sits outside the subagent system. Subagents are agents that receive delegated tasks. The agent sees them through its `list_agents` tool and sends them follow-up messages through `send_to_agent`. Neither tool covers the advisor: it is absent from the `list_agents` results, and `send_to_agent` has no way to reach it. Access is limited to the session's primary thread, so a subagent that hits an obstacle can't consult the advisor. Advisor models are not available on Amazon Bedrock.